Two headers, one for the API key and one for the authentication token, left a C# v12 Claude API client whenever it was configured with both. The v13 `Anthropic` package for API version `2026-10-21` sends keys and tokens through the same `Authorization` header, so it has room for one credential only. The developer picks one of `ApiKey`, `AuthToken` or `ClientOptions.Credentials`.

```csharp
// v12: sent both, each in its own header
// v13: throws an ArgumentException
AnthropicClient client = new() { ApiKey = apiKey, AuthToken = token };
```